# Trust and confirmation in Claude Code: a short lesson

Claude Code stops at certain points to ask whether you trust a folder, a sign-in or a command. Version 2.1.353, released December 18, 2026, revised several of these points. This lesson goes through them in the order a session might meet them.

**At launch.** The folder trust dialog asks whether you trust the place where you started Claude Code. The release shortened it to three things: the folder or repository being trusted, one warning and a docs link. The former lists of that folder's rules, hooks and settings files were removed from the dialog.

**During an MCP sign-in.** When Claude hands you a link to sign in to a Model Context Protocol (MCP) server, finishing in the browser is followed by one more step. Claude Code asks you to confirm, with No selected at first. Sessions that can't ask are directed to `/mcp`.

**After a blocked command.** In auto mode, the prompt that follows a block was improved to show how Claude describes the command. It appears only if auto mode supplies a reason for the block.

**When trust is missing on a self-hosted runner.** This change was marked as breaking. Without workspace trust, git reads fail on a split index and refuse to search submodules. Running `git update-index --no-split-index` undoes the split index.